**Q: Merged header in Office JS throws InvalidArgument when I set its text. Why?**

The `dcf-model` skill in Anthropic's financial-services repository documents this pitfall. After `.merge()`, Office JS still reports the range's original dimensions, so assigning a 1×1 array to `.values` on a 1×8 range fails with `InvalidArgument: The number of rows or columns in the input array doesn't match the size or dimensions of the range`. The skill's fix is to write the value to the top-left cell alone, then merge and format the full range:

```js
ws.getRange("A7").values = [["MARKET DATA & KEY INPUTS"]];
const hdr = ws.getRange("A7:H7");
hdr.merge();
hdr.format.font.bold = true;
```

The skill applies this order to every merged header in a DCF model, including market data, scenario blocks and sensitivity tables.